For a ski resort's guest concierge, two kinds of edits reach the same saved setup. Marketing staff tweak it by hand and should not flatten a colleague's work. A seasonal reset script, on the other hand, must impose its configuration whatever came before.

One endpoint of Claude Managed Agents (beta) serves both cases. UpdateAgent, `POST /v1/agents/{agent_id}`, changes an agent (a saved configuration), and its optional `version` field selects the behavior:

- The staff editor includes `version` (1 or higher). This is optimistic concurrency: a number that does not match returns 409.
- The reset script omits `version`. The update is unconditional, so the last write wins.

Requests carry `anthropic-beta: managed-agents-2026-04-01`. The Python and TypeScript method `client.beta.agents.update` and Go's `client.Beta.Agents.Update` call this endpoint, and the SDK adds the header automatically.